**What do the three arguments of `query()` mean?**

*Experienced Python dev, new to the Python Agent SDK. What can I hand to `query()`, and which parts can I skip?*

Only `prompt` is required. It holds the input prompt, either as a plain `str` or as an `AsyncIterable[dict]` when you want streaming mode.

`options` is optional and takes a `ClaudeAgentOptions` configuration object, where you set things like `system_prompt` or `permission_mode`. Leave it as `None` and the SDK falls back to `ClaudeAgentOptions()`.

`transport` is optional too, with a default of `None`. It accepts a custom `Transport` for communicating with the CLI process.

All three are keyword-only arguments, so the shortest call looks like `query(prompt="Create a Python web server")`.